**Q: My Claude Managed Agents research agent wanders all over the web. How do I keep its searching and fetching to the few sites I care about?**

Set a domain list on the tools themselves. In the `agent_toolset_20260401` toolset, the `configs` array holds per-tool entries, each identified by `name`. Since August 19, 2026, the `web_search` and `web_fetch` entries accept `allowed_domains` or `blocked_domains`.

Because you want only a handful of sites, put `allowed_domains` on both entries, as each tool is configured on its own entry. Use `blocked_domains` when the goal is to exclude certain sites.

Each tool has one further option in the same place. The `web_fetch` entry accepts `max_content_tokens`, and the `web_search` entry accepts `user_location`.